A project tag filter in the Usage and Cost Analytics API (beta header `analytics-usage-cost-2026-08-24`) places its key and value in the request URL, so both can show up in request logs:

```text
tags[claude_project][cost_code][]=CC-4410
```

The alternative is to group by the tag, staying within the limits on grouping, and use the rows for the value of interest. That removes `CC-4410` from the URL, although the key `cost_code` remains there.